**A teammate asked me to add `expo-observe` to our project and mentioned something about "marking interactive." Which part of the Expo plugin for Claude deals with that?**

That is the `eas-observe` skill. The Expo plugin's listing in the Claude plugin marketplace says to use it "for anything related to EAS Observe," and marks it as an EAS service (paid). Adding `expo-observe` to an Expo project is one of the tasks it names. For that setup the listing mentions the AppMetricsRoot/ObserveRoot HOC (higher-order component), along with `markInteractive` and `ObserveInteractiveMarker`. Those last two names are probably what your teammate meant by marking interactive.